**Do any Claude SDK helpers check tool arguments for me?**

*New to this. I want to stream big tool inputs with `eager_input_streaming`, but I read that the API stops validating them. Do I need to write checks by hand?*

Two helpers from the beta tool runner do the schema check for you. In TypeScript, `betaZodTool` validates the parsed input with Zod. In Python, `@beta_tool` does it when the decorated function has typed parameters. Both refuse to call `run`, the tool's implementation, on input that fails validation.

That matters because `eager_input_streaming` turns off the Claude API's buffering and validation of tool input, and the SDKs' tolerant parser can hand back a truncated object without raising. Note the limits: the Python protection depends on typed parameters, and TypeScript's other helper, `betaTool()`, passes along whatever was parsed.